A coach for a high school math team works in Claude Code and wants help with hard contest problems, but only if the answers are checked skeptically instead of waved through. Anthropic's math-olympiad plugin is built for that job. It is a Claude Code plugin in the `claude-plugins-official` marketplace, kept in the folder `plugins/math-olympiad` of the GitHub repository anthropics/claude-plugins-official. Its README describes it in one line: "Competition math solver with adversarial verification." Adversarial verification here means that the checking step tries to break a proof with targeted questions instead of asking only whether it looks correct. The coach adds it from inside Claude Code:

```
/plugin install math-olympiad@claude-plugins-official
```